**Q: I assumed that once I mark a message with `cache_control` in a Claude conversation, I have to keep that marker there forever or lose the cached turns. Is that right?**

No. In multi-turn prompt caching on the Claude Messages API, blocks you marked on an earlier turn are not marked again. You mark the last block of the newest message, and the system finds the longest sequence of blocks it has already cached and uses it for the follow-up request. That lookup is automatic. As long as the request comes within 5 minutes, those earlier, now unmarked blocks are still read from the cache, and the read refreshes their lifetime.